**I assumed only a Compliance Access Key could read the Compliance API Activity Feed. We have an Admin API key. Do we need to get the other kind?**

Not necessarily, since both key types can call the Activity Feed, the Compliance API's record of activity across your organization. What the endpoint requires is a scope, `read:compliance_activities`, on the key that you send.

You can tell the two types apart by prefix. Compliance Access Keys begin with `sk-ant-api01-...`, and Admin API keys begin with `sk-ant-admin01-...`. Each type carries the scope under its own conditions, so confirm that the key you plan to use has `read:compliance_activities` before building on it.